# Grade-Band Guide for Math Lessons Without Illustrative Mathematics

When nothing in a conversation points to the Illustrative Mathematics (IM) curriculum, Anthropic's `k12-lesson-plan-creation` skill for Claude for Teachers treats a math lesson as "not IM-confirmed". The lesson keeps the problem-based sequence that IM lessons also use, Launch → Explore → Discuss → Synthesize → Exit Ticket, with realistic timing and no overloading. It drops IM language: MLR names, Compare and Connect, and Stronger and Clearer Each Time stay out, and Think-Pair-Share and Turn-and-Talk are used.

**K–2** follows CGI (Cognitively Guided Instruction). Explore needs at least one start-unknown and one change-unknown problem. For add/subtract story-problem standards, the set covers add-to, take-from, put-together/take-apart and compare situations. The exit ticket targets start-unknown or change-unknown, and no strategy is modeled before students try. The tape diagram, number bond or drawing that students use must be on the worksheet or anchor chart itself rather than offered.

**Grades 3–5** are problem-based with gradual release, and array or area models appear in Discuss.

**Grades 6–8** are problem-based and use ratio tables, double number lines and coordinate graphs.

**Grades 9–12** use mathematical modeling, with notation formalized in Synthesize, not Launch.

One requirement holds for every math lesson in any band or branch: at least one visual scaffold registered in `shared`, which may be a `data_table`, `number_line` or `fill_table` organizer. It is pulled into the lesson plan with its teacher-facing rationale alongside. Students get a blank `fill_table` to complete or a `number_line` to mark on their worksheet, while a worked reference table that shows the operation or answer structure stays with the teacher because printing it gives away the thinking.